The Flourish Connector for Claude includes five tools named with create, duplicate or update, out of ten in total. They are `flourish_create_visualisation`, `flourish_duplicate_visualisation`, `flourish_update_visualisation_data_bindings`, `flourish_update_visualisation_data` and `flourish_update_visualisation_settings`. All five names refer to a visualisation. The three update tools differ in their ending: data bindings, data and settings. The connector is listed in the Claude marketplace as "Flourish".